**Q: Does Claude Code's secret redaction recognize GitLab tokens? Which prefixes?**

It does. Claude Code 2.1.232 (August 13, 2026) added secret redaction for these GitLab token families:

- `glrt-`
- `gloas-`
- `glptt-`
- `glagent-`
- `glimt-`
- `glsoat-`
- `glcbt-`
- `glft-`
- `glffct-`

The release also added full redaction of routable tokens that start with `glpat-` or `gldt-`.

Stored CLI configuration was covered as well. In 2.1.232 the config store of the `glab` CLI got the same sandbox protection and credential-path protection that `gh` has in Claude Code.